Adding filesystem operations to Model Context Protocol Resources raises the question of how they affect change notification and caching, and the Filesystems Working Group is chartered to specify the answer. The planned work covers the interaction with the resource update notification, the field for time-to-live, the field for cache scope and the last-modified annotation. In the protocol these are written `notifications/resources/updated`, `ttlMs`, `cacheScope` and `lastModified`, in that order.